**The LiteLLM master key**

The LiteLLM master key grants whoever holds it full admin access to the proxy. For a LiteLLM gateway serving the Claude for M365 Office add-ins, generate it as a long random value beginning with `sk-`. Store it in your secret manager and share it with administrators only. These steps belong before users connect. People using the add-ins get LiteLLM virtual keys as their gateway token, never this key.